Before renaming a function in a large backend, Oluwaseun asks Claude Code to find where the function is defined and everything that calls it. He watches Claude scan file after file to build the answer, and each read adds more text to the session that has little to do with his rename.

A code intelligence plugin fits this job. With one installed, Claude Code can find a symbol's definition or its callers through the language server instead of scanning files. A symbol here means a named piece of code such as Oluwaseun's function.

The difference matters most in big repositories, where file reads unrelated to the task can fill the context window, cost tokens, and degrade Claude's performance. The plugin is independent of Claude Code's other large-codebase settings, so he can add it alongside per-directory CLAUDE.md files or `Read` deny rules without changing them.